**Who on the team can realistically set up SPIFFE federation with the Claude API? I have an ordinary Console login and hoped that would do.**

It depends on what that login is allowed to create. Setting up Workload Identity Federation (WIF) for SPIFFE workloads requires permission in the Claude Console, within your Anthropic organization, to create three kinds of objects: service accounts, federation issuers and federation rules.

Console permission covers only Anthropic's side. You also need a SPIFFE deployment that already issues workload identities and makes JWT-SVIDs (identities in signed JWT form) available to the workloads that will call the Claude API. X.509-SVIDs won't substitute, since WIF accepts JWT-SVIDs only.